**Do uploaded files travel with a shared Claude chat?**

New to Claude here. I attached a spreadsheet and a couple of documents to a chat, and now I'd like to send a friend a public link to the conversation. Will he get those attachments as well?

He won't. A public link, available on the Free, Pro, Max, and Ultra plans, gives anyone who has it a view-only snapshot of the Claude chat, and files you attached to the chat are left out of that snapshot. Your friend can read the conversation as it stood when you shared it, but the spreadsheet and documents themselves aren't included.